**Q: Which of Claude's Microsoft add-ins are fully released, and which are still in testing?**

Anthropic's announcement, titled "Collaborate with Claude across Excel, PowerPoint, Word and Outlook," made three add-ins generally available: Claude for Excel, Claude for PowerPoint and Claude for Word. The fourth, Claude for Outlook, entered public beta in the same announcement, open to all paid plans. So the spreadsheet, presentation and document add-ins reached full release at that point, while the email add-in remained a beta product. Together the four make up Claude for Microsoft 365, and Claude keeps the full context of a conversation as it moves between tasks in those apps.